**Why an MCP extension's identifier stays the same**

Implementers should not have to rewrite code each time a Model Context Protocol (MCP) extension changes stage, which a name like `io.modelcontextprotocol.experimental/<name>` would require. Experimental and Beta extensions should signal breaking changes through the `revision` setting. Nor should implementers support old and new behavior side by side indefinitely, the result of SEP-2133's rule of a fresh identifier per breaking change. For Stable extensions the negotiated protocol revision selects the behavior, unless both versions must exist under a single revision, which does call for a new identifier. SEP-3392, created 2026-09-25, made both choices.